**Q: The bug bounty rules for anthropics/k12-teacher-skills are spelled out in the repo's SECURITY.md, correct?**

No, that file only points to them. The security policy of anthropics/k12-teacher-skills, Anthropic's GitHub repository of agent skills for Claude for Teachers, has a short part headed "Anthropic Bug Bounty", and it says that the Bug Bounty Program Guidelines are defined on Anthropic's HackerOne program page, https://hackerone.com/anthropic. Read the guidelines there. HackerOne is also where Anthropic manages its security program, and the policy links separately to a HackerOne submission form for reporting validated vulnerabilities in the project.